One customer of a sports-coaching app assumes that a role able to delete conversation records must also be able to open them. The app's developer wants to confirm or correct that before a call.

The assumption is wrong for Enterprise Frontier Safeguards (EFS) on Claude Platform with a customer-held bucket. The transcripts role's policy in the EFS Amazon S3 Terraform setup file has no `s3:GetObject` anywhere. Removal comes from two statements, both requiring source identity `anthropic-efs-transcripts-removal`. `TranscriptsRemovalListsVersions` allows `s3:ListBucketVersions` for the prefix `transcripts/*`, and the second deletes versions permanently:

```hcl
{
  Sid       = "TranscriptsRemovalDeletesVersions"
  Effect    = "Allow"
  Action    = "s3:DeleteObjectVersion"
  Resource  = "${local.bucket_arn}/transcripts/*"
  Condition = { StringEquals = { "aws:SourceIdentity" = "anthropic-efs-transcripts-removal" } }
},
```

The published file serves for review alone. What the customer runs is the file from the **Connect storage** dialog box.